# Four Mistaken Beliefs About Claude's OpenTelemetry Spans

**"All Claude spans come from one place."** Claude Platform has two producers of OpenTelemetry (OTel) spans. The Anthropic SDK emits them under SDK tracing, and the Claude API emits them under API tracing. Either can run alone. When both are on, the SDK spans and the API spans for one request appear in the same trace.

**"Token counts require both kinds."** Token usage is recorded by SDK tracing, by API tracing, and by the two combined. The same holds for Messages API requests and Message Batches API requests. A team that only wants those three things gets them from whichever kind it enables.

**"SDK tracing sees everything we send to Claude."** Its coverage stops at clients that use the Anthropic SDK. A service that reaches Claude through the OpenAI SDK, or through any other client, produces no SDK spans. API tracing covers any client, whether it runs alone or alongside SDK tracing. It is supported on the Claude API, Claude Platform on AWS, and Claude Models on Google Cloud (Anthropic managed).

**"The same instructions apply to Claude Code and Cowork."** The tracing described here concerns the Claude API and the Anthropic SDK. Three other products have separate guidance:

| Product | Topic to look up |
| --- | --- |
| Claude Code | Claude Code monitoring |
| Agent SDK | Agent SDK observability |
| Cowork | Cowork activity monitoring |

The Agent SDK and the Anthropic SDK have similar names, so check which one a service uses before choosing setup instructions.